A stream from `client.messages().create_stream(params)` gets no automatic retry from the Claude API Rust SDK after it starts. If an API error interrupts it partway, the error is `anthropic::StreamError::Event`, and the SDK does not begin the stream again.

```rust
while let Some(event) = stream.try_next().await? {
    if let Some(text) = event.text_delta() {
        print!("{text}");
    }
}
```

In this loop, the `?` after `try_next().await` hands an error to the calling function. A program that wants another attempt has to issue the request again in its own code.